While tidying a managed-agent cookbook in Anthropic's claude-for-legal repository, Mei removed a tool from one subagent's YAML file. The cookbook's documentation still lists that tool, and she wonders whether the stale line matters.

It does. The repository's CLAUDE.md says that a cookbook README's security table and the comments in `agent.yaml`, the orchestrator's file, must match what the YAML actually grants. Its wording is direct: "Don't claim a tool a subagent doesn't have." According to CLAUDE.md, this is one of two cookbook rules that `scripts/lint-tool-scope.py` enforces; the other limits the orchestrator to local-only tools.

So Mei deletes the tool from the security table in the cookbook's `README.md`, corrects any `agent.yaml` comment that still mentions it, and runs the lint before opening her pull request:

```bash
python3 scripts/lint-tool-scope.py
```